Once a recipient modifies or installs a GPL-covered work in a User Product, such as a consumer product, the duty to supply installation methods and keys does not extend to ongoing support service, warranty or updates for that work or that product. Network access can be refused in two cases: the modification itself materially and adversely affects how the network operates, or it violates the network's communication rules and protocols. Both limits belong to the Installation Information provisions in section 6 of the GNU General Public License v3.0, which THIRD_PARTY_NOTICES.md in the anthropics/skills repository reproduces for FFmpeg 7.0.2.